Released on June 9, 2026, Claude Fable 5 now carries the status "Active (legacy)" on Claude Platform. Both words matter. The model is still available under the Claude API ID `claude-fable-5`, and it is no longer the current member of the Fable line. That position belongs to Claude Fable 5.2. Anthropic advises developers who use Claude Fable 5 to consider migrating to Claude Fable 5.2, and it publishes a migration guide describing what changes in the move from one model to the other.